# Worked example: three sign-in errors in one Claude Desktop on 3P rollout

An administrator deploys Claude Desktop on third-party (3P) with an LLM gateway and Okta single sign-on. Devices receive a managed profile that doesn't set `bootstrapUrl`.

**First attempt.** The app reports `no credential configured for provider "gateway": set inferenceCredentialKind or one of the credential fields`. The configuration in use has no `inferenceCredentialKind: "interactive"`. Because this profile doesn't set `bootstrapUrl`, the profile is the right place for the key, so the administrator adds it there and pushes the profile to devices.

**Second attempt.** The sign-in page says `This server isn’t set up for sign-in`. That message nearly always points to an `inferenceGatewayOidc` value that is missing or isn't valid JSON. The administrator finds that the single sign-on settings were typed as separate dotted keys instead of one `inferenceGatewayOidc` value. Re-exporting from the in-app configuration window fixes it. Copying the `.mobileconfig` example for the single sign-on configuration keys is the other available fix.

**Third attempt.** The app shows `Token exchange failed (HTTP 401)`. The Okta application was registered as a confidential (Web) client, which expects a client secret, and Claude Desktop doesn't send one. The registration needs to be a public/native client. Since application type generally can't be changed after creation, the administrator creates a new Okta application of type **Native Application**. In Entra ID the corresponding choice would be the **Mobile and desktop applications** platform.